The Nevis MCP connector gives Claude five tools for notes kept in Nevis, the company that calls itself "the AI platform for wealth management":

```
nevis_create_note
nevis_get_note
nevis_list_notes
nevis_update_note
nevis_delete_note
```

As the names indicate, they create, get, list, update and delete notes. Capturing notes without leaving the conversation is one of the things a connected user with an active Nevis account can ask Claude to do.